No errors appear, yet a patent-drafting helper's web research has turned thin: every result comes from the same two sites. Its Claude Managed Agents cloud environment uses `limited` networking, with those two hosts listed and both `allow_package_managers` and `allow_mcp_servers` switched on.

Filtering by `allowed_hosts` explains the pattern. Starting October 7, 2026, `web_search` in such an environment omitted results from hosts that `allowed_hosts` does not match. With no hosts listed at all, `web_search` returns no search result and `web_fetch` returns no page.

The two switches do not help, because `allow_package_managers` and `allow_mcp_servers` add no hosts for these tools. To widen the research, the developer adds each wanted host to `allowed_hosts`, bearing in mind that doing so also opens the host to the sandbox.